A personal finance dashboard lets users ask things like "show my checking and savings balances." The developer's loop grabs the first tool request in each reply, and the logs show one reply that asked for both accounts while only checking was fetched.

This is parallel tool calling on the Claude API. When Claude has multiple independent calls to make, it might put several `tool_use` blocks, each one a tool request, into a single response. Code that stops at the first block skips the others.

The agentic loop has to walk through all of `response.content`. In the Anthropic Python SDK, with `run_tool` as the app's own function:

```python
for block in response.content:
    if block.type == "tool_use":
        result = run_tool(block.name, block.input)
```

The type check matters because the content can also hold text blocks. All the results then go back together in one user message.